An application that reads streamed Claude output from Amazon Bedrock's `bedrock-runtime` integration is consuming AWS EventStream, and that format is not the one it will receive after moving to Claude Platform on AWS. An application on `bedrock-mantle` sees no change of streaming format in the same move. The reason is that `bedrock-mantle`, the Claude API and Claude Platform on AWS share one streaming format, which is SSE.